Cache reads in Claude's prompt caching fall into three price groups, each a percentage of the model's own base input price.

- 2.5%: Claude Fable 5.2, Claude Mythos 5.2, Claude Fable 5.1 and Claude Mythos 5.1
- 5%: Claude Opus 5.6, Claude Opus 5.5, Claude Sonnet 5.6 and Claude Sonnet 5.5
- 10%: other models

The model a request uses determines which of the three rates applies.